Two wine distributors merge, and Inès is told to combine their sales assistants. One runs on Claude Models on Google Cloud (Anthropic managed), the other on Claude Models on Google Cloud (Google managed). Sales reps want every tasting claim linked to the producer's note it came from, and Inès wonders whether that forces a choice between the two offerings.

It doesn't. Citations, the feature that points from Claude's claims to supporting passages in supplied documents, work through the Messages API with all models in both Google Cloud offerings. Because the notes are short and separate, she uses a custom content document, where each text block is one citable chunk:

```json
{
  "type": "document",
  "source": {
    "type": "content",
    "content": [
      {"type": "text", "text": "The white shows citrus and flint."},
      {"type": "text", "text": "The red rests in oak before bottling."}
    ]
  },
  "title": "Producer Notes",
  "citations": {"enabled": true}
}
```

Citations of type `content_block_location` identify the note through `start_block_index` (0-indexed) and `end_block_index` (exclusive).